**Getting a file into or out of a connected app from Claude**

Someone who wants Claude to put a freshly made presentation into cloud storage, or to fetch a contract from an app for a joint review, is looking for the beta feature called file transfers with connectors. Availability depends on the plan. Pro, Max, and Ultra users are receiving it through a gradual rollout. Team and Enterprise organizations have it disabled until an owner enables it. The Free plan is set to follow the others.